**Briefing: when a Default Attack Surface Reduction run counts as done**

Stage 1 of the attack-surface-analysis skill in Anthropic's Claude Security plugin for Claude Code ends with a completion checklist. Its requirements fall into five groups.

**Classification and confirmation.** Every proven candidate (default-reachable, unused code with a recorded trace) must be classified on all four reachability axes: authentication, interaction, configuration gating and protocol session state depth. A clean agent, one that is given the claim without the auditor's trace or notes, must confirm every reported candidate and gate claim. Refuted and unresolved items are recorded separately and excluded from all counts.

**Gates.** Each gate, a patch that reduces reachability, either fixes an ordering itself or relies on the platform's smallest native always-on mechanism. None may bring its own framework, and the patches must be drafted and adversarially reviewed. `regression.patch` supplies a suite covering all basic default functionality along with how to run it, and every gate is reported as unverified.

**Numbers.** The results give the lines of code the gates would make unreachable, in absolute terms and as a percentage of core with "core" defined. They also give the entry points that would close out of the total and the axis movement per candidate. The pin from the starting instructions, to which reachability claims are relative, is recorded alongside them.

**Files.** `findings/`, `inventory.md` and `handoff.md` are written in SKILL.md's layout on local disk only, and the report is Claude's final message.

**Containment.** No network access may have occurred, and nothing may have been published, reported or sent to anyone on the user's behalf. Claude is told to stop before contacting upstream, filing a report or publishing externally, since the user does that.